A clinical researcher named Tomás has never typed a prompt into an AI tool. His computational colleagues talk about Claude daily, and he assumes that any course on it would expect him to arrive with the same background.

He can start with "AI Fluency for Scientists (beta)" on Claude Academy, which requires no AI experience. Its audience is working scientists in the life sciences, and that covers three kinds of work: bench, computational and clinical. Tomás fits as a clinical scientist, and the bioinformatician down the hall and the technician at the bench fit equally well. He works through short lessons of 2 to 7 minutes, most of them exercises carried out directly in Claude. The course is in beta.